**A 400 after moving a refusal retry to another workspace or platform**

If a request is refused by Claude's beta Messages API in one workspace and the credited retry is sent from a different workspace, or through a different platform, the API answers with a 400. Sending the credit again for a prefix that is already warm behaves differently: it is allowed, yet nothing more is credited. These limits apply to `fallback_credit_token`, the opaque code that refunds the cache-miss cost of a fallback-model retry.